**Can Claude actually make a slide deck, or only write the text for one?**

Claude can build the whole presentation, not just the wording. Describe what the deck should cover, such as a sales proposal for a client, along with your design preferences, and Claude produces slides with layouts, data visualizations and consistent typography.

Set your expectations for the first result, though. Treat the deck that Claude returns first as a draft, not as the file you hand to the client. Budget time for a few rounds of revision, where you tell Claude what works and what needs to change until the slides meet your standards.